Whole-application approval, once a user profile has it, is the reason to keep that profile in service for Enterprise Frontier Safeguards (EFS) on Claude Platform. An application on this path needs one user profile approved for the whole application. Setup may create another profile along the way, but its appearance is no cue to move over. Continue sending the ID of the approved profile in the `anthropic-user-profile-id` header.